**Writing the statement for the two `RateLimitIncreaseRequest` actions**

`CreateAccountRateLimitIncreaseRequest` and `ListAccountRateLimitIncreaseRequests` are account-scoped IAM actions on Claude Platform on AWS, tied to the **Request higher limits** button in the Claude Console. Neither has a public API route, so route-to-action tables omit them. A statement that sets `Resource` to a workspace ARN such as `arn:aws:aws-external-anthropic:{region}:{account-id}:workspace/{workspace-id}` grants neither action. Set `Resource: "*"` instead.